# Questions and answers on what Zoom's `phone:master` scope covers

These answers draw on the classic OAuth scopes reference in the Zoom plugin for Claude, found at `partner-built/zoom-plugin` in anthropics/knowledge-work-plugins. It describes `phone:master` as "View and manage all sub accounts' Zoom Phone information".

**Can an app restrict who calls in or where calls go out?**
Yes. The scope is associated with creating and listing blocked lists and with listing and deleting an extension's inbound block rules. Outbound calling countries or regions can be updated at account and user level, and outbound calling exception rules have APIs at user, site and common area level.

**Which administrative settings are included?**
Customized outbound caller ID numbers, monitoring groups and phone roles all have associated APIs, as do "Update account policy" and "Update user policy".

**Are call history and recordings read-only?**
No. Besides listing call logs and getting an account's logs, log details and call QoS, an app can sync a user's call logs, delete a user's call log and update voicemail read status. Call recordings and a user's recordings can be fetched, and a phone recording transcript downloaded.

**Does it reach text messages and fax?**
It does. The APIs include "Get user's SMS sessions", "Get SMS session details", "Sync SMS by session ID", "Upload fax file" and "Send fax". Opt statuses of numbers assigned to an SMS campaign can be listed and updated. For costs there are "Get fax charges usage report" and "Get SMS/MMS charges usage report".

**What is available for emergency services?**
Emergency addresses can be added, listed, updated and deleted. "Batch add emergency service locations" and "Update emergency service location" handle locations. Three listing APIs complete the group: "List nomadic emergency services users", "List tracked locations" and "List real time location for IP phones".